A ticket-triage bot for a bike-rental chain answers customers without trouble, yet its new step that uploads damage photos fails with HTTP 403 on every attempt. The bot runs on Claude Models on Google Cloud (Anthropic managed), and its developer first suspects a malformed upload.

The status code points to access instead. This offering controls access through Google Cloud IAM (Identity and Access Management). Each API route needs one permission from the `claude.googleapis.com` service, and Google Cloud returns HTTP 403 when the caller doesn't hold it. Success on one route therefore says little about another: `POST /v1/messages` needs `messages.create`, while `POST /v1/files` needs `files.create`.

The developer looks up the permission for the failing route, `files.create`, and has a role containing it granted on the Google Cloud project. Among the predefined roles, `roles/claude.user` and `roles/claude.admin` both include it.